**Cleaning up a PR: there's a `"display": "summarized"` key in our `thinking` dict. Looks redundant. Safe to delete?**

Only if nothing in your code reads the thinking text. In the Claude API, `display` determines whether thinking blocks contain text. Its default is omitted on Fable 5/5.1/5.2, Mythos 5/5.1/5.2, Opus 4.7+ and Sonnet 5+, which leaves the thinking text empty. The `"display": "summarized"` key is the opt-in that gets you summarized thinking text on those models. Remove it on Claude Opus 5.6, for instance, and `block.thinking` in the Python SDK comes back empty.

```python
# Empty thinking text on the models listed above
thinking={"type": "adaptive"}

# Summarized thinking text
thinking={"type": "adaptive", "display": "summarized"}
```